Lena, a QA analyst, keeps a file of MCP (Model Context Protocol) server definitions that must stay identical across test runs. Until now she has copied it to a temporary folder before every session so that nothing could alter the original.

The MCP Inspector's `--config <path>` flag removes the need for the copy. It opens a read-only session: the file is served as-is and is never written, seeded, or migrated. It cannot be edited in the web UI either.

```bash
mcp-inspector --config ./test-servers.json
```

Two properties separate it from `--catalog`, the flag for the Inspector's writable list. `--config` has no default path, so Lena must pass it on each run. And a missing file produces an error; if she mistypes the path, the Inspector does not create a new file there.